**Default concurrency of a Claude Code workflow run**

A workflow run in Claude Code executes up to 16 agents at once by default. The number is lower when Claude Code has fewer CPUs available. Any `agent()` calls beyond the limit are queued and wait until a slot is free. On Claude Code v2.1.269 or later, the environment variable `CLAUDE_CODE_WORKFLOW_MAX_CONCURRENT_AGENTS` replaces this default with a value from `1` to `256`, and higher values use more memory.